An operator who deploys a Claude Enterprise MCP tunnel with Argo CD, or with `kubectl apply` or Kustomize, will meet upgrade steps that give no separate directions for that tool. In those places, follow the Helm directions. They assume values stored in `values.yaml` and an install called `mcp-tunnel`, so swap in the real install name throughout if it differs. With Docker Compose, run each command from the directory where that install is deployed. These are the default rules for tunnel upgrade commands, and an individual step can override them.